A weather-alert service keeps its code on GitHub. The developer searched the agent's definition for a place to name the repository, found only model, prompt and tools, and began zipping the project by hand.

In Claude Managed Agents, the repository is attached on the session. The TypeScript call `client.beta.sessions.create` takes a `resources` array, and a `github_repository` entry in it has four further fields. `url` identifies the repository, `mount_path` gives its location, `authorization_token` carries the token (read here from an environment variable), and `checkout` selects the branch.

```typescript
const session = await client.beta.sessions.create({
  agent: { type: "agent", id: agent.id, version: agent.version },
  environment_id: environment.id,
  resources: [
    {
      type: "github_repository",
      url: "https://github.com/owner/repo",
      mount_path: "/workspace/repo",
      authorization_token: process.env.GITHUB_TOKEN,
      checkout: { type: "branch", name: "main" },
    },
  ],
});
```

The `agent` and `environment` here are created beforehand, and the stored agent ID is reused for later sessions.